Tracking permission to record a Zoom meeting takes four callbacks in the Windows C++ template from the partner-built Zoom plugin in Anthropic's knowledge-work-plugins repository. An accepted or denied local recording privilege arrives through `onLocalRecordingPrivilegeResponse(bool bAccept)`. A privilege that is granted or revoked arrives through `onRecordPrivilegeChanged(bool bCanRec)`. Request statuses come through `onRecordingPrivilegeRequestStatus(RequestRecPrivilegeStatus status)` and, for local recording, `onLocalRecordingPrivilegeRequestStatus(RequestLocalRecordingStatus status)`. The class holding all four is `MeetingRecordingCtrlEventListener`.

```cpp
void MeetingRecordingCtrlEventListener::onLocalRecordingPrivilegeResponse(
    bool bAccept) {
    std::cout << "Local recording privilege " 
              << (bAccept ? "accepted" : "denied") << std::endl;
}
```